Well-chosen cases, a working harness, accurate metrics and a trustworthy grader do not guarantee that an eval can settle whether one Claude API configuration beats another. The effect may be too small for the eval to make out, which leaves its scores useless for that choice. What is missing in that case is resolution. Test for it ahead of the first full pass, then repeat the test before a hillclimb (iterative improvement against the eval) starts its first round, because paid rounds spent before the discovery make it expensive.